After a repository cleanup, a game studio notices that Claude in Slack can edit a fresh prototype but has lost the engine code. The sync script still sends `acme/api`, which was the engine's old name and now belongs to the prototype.

This follows from how the Claude Tag API (beta, for Claude Enterprise organizations only) handles repository updates to a Bundle, the object through which Claude gets repository access in Slack. When the API accepts a former name, the request does two things. It grants access to whatever holds that name now, and it removes the renamed repository or GitHub organization that the list left out.

A stale saved list can therefore point Claude at a different repository. Before sending, call Get Bundle Repositories, whose entries use the names that GitHub has at request time, and correct your copy.